**My monitor marks a workflow thread as failed whenever it sees `model_rate_limited_error`. A colleague says that's wrong. Is it?**

Your colleague is right. In a Claude Managed Agents workflow run (dynamic workflows, beta), a thread's own stream can get a `session.error` of type `model_rate_limited_error` or `model_overloaded_error` when a model request is rate limited or the model is overloaded. Check `retry_status.type`:

- `retrying`: the server is retrying the request, and the thread is still working.
- `exhausted`: the thread has failed.

A failed thread doesn't always end the run. If the workflow, the agent-written program driving the run, lets that failure end it, the run ends with `program_error`. That error doesn't name the cause, so read the failed threads' events to find it.